**Our stance on vendors training AI on our data is basically "case-by-case." I assumed I could give the commercial-legal plugin that one answer during onboarding and move on. Doesn't that cover it?**

It doesn't. The cold-start-interview skill, the onboarding interview of the commercial-legal plugin in Anthropic's claude-for-legal repository, says that a single "Hard no / case-by-case / don't care" answer on AI/ML training rights is not enough. The reason lies in how the answer gets used: the plugin's review skill runs a seven-point sub-checklist on this clause, and each of those dimensions needs its own playbook position. The skill instructs Claude to ask through each dimension in turn, from explicit training grants to the downstream regulatory chain.